**What a final result closes (async tools, Claude Messages API)**

The final result marks the end of an async tool call, a call that the application first answered with `status: "running"`. A late result with no `status` counts as final, and so does one marked `completed` or `failed`. From that point the application sends no more `tool_result` blocks with that call's `tool_use_id`. Should the underlying work produce additional output afterward, the application drops it.